**Does `ant profile activate default` wipe my admin login for the Claude Admin API, or is it still sitting on my laptop?**

It's still there. Switching the `ant` CLI away from the profile you signed in under leaves that profile's credential on disk. You can keep it for your next admin session.

If you won't need it then, log out of that profile by name:

```bash
ant auth logout --profile admin
```

Substitute your profile's name if you called it something other than `admin`. The command revokes the profile's tokens on the server and deletes the credential. `ant auth logout --all` is broader, since it removes every profile and credential, and it is the command for when you have no other profile.